**I've heard that GitLab's AI features go beyond writing code and even deal with security vulnerabilities. Is that right?**

Yes. Anthropic's customer story on GitLab says the company integrated AI throughout its platform once more advanced models became available, and it names four kinds of features. Generative coding is one, alongside interactive chat and planning summarization. The fourth is the security-related one: explaining and remediating software vulnerabilities. This spread matches the scope of GitLab's DevSecOps platform, which covers development, deployment and security across the entire software development lifecycle.